Before a prospecting tool pulls in a batch of contacts, Devon wants to know what the import will cost in credits. He manages outbound for a logistics broker, and he also wants to learn who wrote back once the emails are sent.

Enginy, a B2B prospecting plugin in the Claude marketplace, addresses both ends according to its listing. It shows credit estimates before an import, so Devon sees the expected usage ahead of committing to a list. After a campaign launches, it tracks replies.

The listing also gives an instruction to anyone sending cold email, meaning email to people who have not been contacted before: "Include an unsubscribe option in every cold email and honor opt-outs." For Devon, that means each cold message carries a way to unsubscribe, and anyone who opts out stops receiving his emails.